Cost per closed job, taken from the CRM, is the single number an owner is given to steer ad spending by, while the ad platform's figure is marked as the optimistic bound. Getting there means placing each campaign's platform results next to CRM leads and closed deals for that source and date range, each labeled by its reporter. In a sample report, USD 1,840 of spend shows 34 platform conversions at USD 54 each against 6 jobs at USD 307 each. The method and sample come from the ad-manager skill in Anthropic's Small Business plugin.